**Keeping a manual cached for an hour and history for five minutes**

A long-lived reference document and a short-lived conversation do not need the same cache lifetime. On the Claude API, a policy manual suits a 1-hour prompt cache because it persists, and conversation history suits a 5-minute one because it is ephemeral. Auto caching supplies only one sliding breakpoint, so this combination of lifetimes, known as mixed TTLs, is a case for explicit breakpoints: `cache_control` markers that the developer positions by hand, up to four.